**Q: Which Opus is cheapest per token right now?**

Claude Opus 5.6 and Claude Opus 5.5 share the lowest Opus rates. In USD per MTok (million tokens), each one costs:

| Rate | Price |
| :-- | :-- |
| Base input | $4 / MTok |
| 5-minute cache write | $5 / MTok |
| 1-hour cache write | $8 / MTok |
| Cache hit or refresh | $0.20 / MTok |
| Output | $20 / MTok |

A cache write stores a prompt prefix in the prompt cache, and a hit reads it back and refreshes it. These prices undercut Claude Opus 5 and earlier Opus models. Claude Opus 5, for comparison, charges $5 / MTok for base input, $0.50 / MTok for cache hits and $25 / MTok for output.